Displaying video in a Windows Zoom Video SDK application involves three actions, and the Zoom plugin's Canvas API example (`video-rendering.md` in `anthropics/knowledge-work-plugins`) assigns each to a callback. Subscribing to the local user's own video belongs in `onSessionJoin`. Subscribing to a remote participant's video, on the condition that it is turned on, belongs in `onUserVideoStatusChanged`. Unsubscribing and cleanup belong in `onUserLeave`. The example's name for this mapping of callbacks to actions is the "video subscription flow".